If Claude for M365 telemetry is blocked by the browser before any authentication header goes out, the likely cause is an unanswered CORS preflight, not a bad credential. The add-in's exports are cross-origin browser requests, and endpoints built for server-to-server traffic usually ignore such preflights. Managed OTLP (OpenTelemetry Protocol) ingest endpoints like Grafana Cloud fall into this category.